Rashid leads engineering at a company whose sellers want an assistant that reports on their shop and proposes edits to it. He needs a list of what his team must build to connect it.

In anthropics/commerce-agents, that list is `MerchantBackend` in `merchant_agent/backend.py`, an abstract class with 16 abstract methods in two equal halves. Eight are reads: three for performance, two for the catalog, two for inventory and order health, and one for pricing. The other eight form the change lifecycle: five `stage_*` methods, plus `get_pending_changes`, `apply_change` and `discard_change`. Three more methods have defaults and are not among the 16: `execute_analysis_query`, `get_analysis_schema` and `get_merchant_context`. Rashid can split the work between two engineers, one taking the eight reads and the other the eight methods that stage, list, apply and discard changes.